Five US dollars is the smallest amount of Claude API credit that can be bought. A developer with a new account, which includes no free credits, can begin using the API by making a purchase of $5 USD or more. The transaction takes place in the Claude Console, on the Billing page, whose address is `platform.claude.com/spending/billing`.